**Q: I'm new to picking models. Can't I just use the largest Claude model with every reasoning option switched on and skip the benchmarking?**

The eval-audit-and-sweep skill for Claude Code argues against that. It comes from the "Picking the Right Model" workshop at the Code with Claude conference, in the `rightmodel` folder of anthropics/cwc-workshops. Its Phase 2 reference, `references/sweep.md`, sets out to find which (model, parameters) cell, meaning one model paired with one set of settings, gives the best quality per dollar and per second for your task. In its words, the answer is almost never "the biggest model with everything turned on," and the only way to know is to measure. The guide is framework-agnostic, and harness details live in companion files such as `tau2-bench.md` for Sierra's tau2-bench.